Gustavo has cloned a stranger's open-source project and wants to continue his Claude Code conversation inside it, but he is wary of what the project's configuration might switch on. The `/cd <path>` command, which moves a session to another primary working directory, gives him a chance to look first.

When the target directory isn't trusted yet, Claude Code shows a trust prompt. It lists the allow rules, additional directories, hooks, and helper commands that the directory's settings would activate, so Gustavo can review them before accepting. The review matters because the new directory's project configuration applies as soon as the session moves. If he declines, the session stays where it is.

Versions before Claude Code v2.1.246 didn't list what the directory's settings would activate in this prompt.